**Q: I'm new to Claude API citations. I have the little [1] markers showing in my answer text, but what goes in the list at the bottom?**

Two fields from each citation supply it: `cited_text` (the quoted passage) and `document_title` (the title of the document it came from). The Python `visualize_citations` function in the Claude Cookbook's Citations notebook ends its output with one line per unique citation, in the form `[1] "cited text" found in "Document Title"`:

```python
citations_list.append(
    f'[{citation_counter}] "{cited_text}" found in "{doc_title}"'
)
final_output = formatted_text + "\n\n" + "\n".join(citations_list)
```

The append runs only for a citation not seen before, and the join runs once at the end. A line from the notebook's PetWorld example reads:

```
[1] "Once your order ships, you'll receive an email with a tracking number." found in "Order Tracking Information"
```